A supply chain manager at a furniture maker oversees three groups: the people who purchase materials, the people who schedule the factory, and the people who take customer orders. All of them spend the day in Infor M3, and she wants to know whether Claude can help with their work there.

The Claude marketplace lists a plugin for those roles, Infor Industry AI for Claude, at claude.com/marketplace/plugins/infor-industry-ai-for-claude. The listing addresses it to buyers, production planners and customer service reps in Infor M3, which matches her three teams.

She has one prerequisite to settle first. The plugin requires the M3 connector, which the listing names as M3 BE MCP. Her plan therefore has two parts: have the M3 connector in place, and use the "Add to Claude" link on the plugin's listing page.